**I'm moving our self-hosted Claude Managed Agents worker from Python to TypeScript. I figured the import would be `lib/environments` again, but what is it?**

TypeScript keeps it elsewhere: import `EnvironmentWorker` from `@anthropic-ai/sdk/helpers/beta/environments`. The class name stays the same across SDKs, while the path changes:

- **TypeScript:** `@anthropic-ai/sdk/helpers/beta/environments`
- **Python:** `anthropic.lib.environments`
- **Go:** `anthropic-sdk-go/v2/lib/environments`

Your guess follows the Python and Go layout, where the class is under `lib`. The TypeScript path uses `helpers/beta` instead. `EnvironmentWorker` is the worker class for self-hosted environments in the Managed Agents beta, and the factory `client.beta.environments.work.worker(...)` returns the same class if you'd rather get it from the client.